**Picking the event to subscribe to**

*Setting up a webhook for Claude Managed Agents so that my own sandbox worker only spins up when needed. What event name do I register?*

Register `session.status_run_started`. In a self-hosted environment (`config.type: "self_hosted"`), the agent loop stays with Anthropic while tools execute on your infrastructure, and a worker pulls work from Anthropic's queue. The always-on way to do that is `EnvironmentWorker.run()`, which loops until cancelled. A webhook for `session.status_run_started` replaces that standing process: the delivery is your cue to start working.

The worker still claims its work from the queue. Verify the delivery, acknowledge it, and then drain the queue with the work poller in a background task, giving each claimed item to `handle_item()`.